/reactivate is the win-back command in the Claude Small Business plugin. It finds customers who have stopped buying and drafts a personal win-back message for each one. Three skills run under it: review-reputation, outreach-composer and crm-autopilot. Claude shows the result before anything sends. The plugin can be added on a Pro, Max, Ultra, Team or Enterprise plan.